# Questions and answers on operating sentry-autofix

sentry-autofix is the Claude Managed Agents quickstart in anthropics/claude-quickstarts that fixes Sentry errors and opens pull requests.

**Where does the host server keep track of fixes in progress?**
Nowhere of its own, since it stores nothing. The Managed Agents session carries the state: its metadata identifies the Sentry issue, and its event log shows how far the fix has come.

**What if the webhook is retried, or the host restarts mid-fix?**
Retries don't lead to a second fix. After a restart, the host resumes the existing session when the issue is next delivered or when you run `npm run fix` for that issue.

**Why would `sentry-login` refuse to save a token?**
This helper obtains the Sentry credential for the vault, and it requests only `org:read`, `project:write` and `event:write`, three of the five scopes on offer. A token reporting any other scope is not stored. On Sentry's approval screen, leave **Inspect Issues & Events** and **Seer** checked and nothing else.

**Does changing the model or prompt discard the stored Sentry credential?**
No. Edit `agents/issue-fixer/agent.yaml`, which is also where tools are changed, and run `./agents/setup.sh` again; the vault's existing Sentry credential survives the re-run. During it, `ant apply` updates whatever differs and records the IDs in `claude-lock.json`, the file the app reads.

**Does it work without Seer?**
Yes, provided you have a Sentry organization. Seer, the source of root cause analysis, is a paid add-on. Lacking it, the agent works only from the stack trace, and the pull request says so.